**How do I see which workspaces are on one of my telemetry destinations?**

Call List Telemetry Destination Workspaces, one of the Claude API's Organization endpoints. A telemetry destination is an OpenTelemetry destination registered for the organization, and it has a workspace list. To read that list, send a GET request with the destination's ID in place of `{destination_id}`:

```
GET /v1/organizations/telemetry_destinations/{destination_id}/workspaces
```

The workspaces come back newest entry first, so the most recent entry on the destination's workspace list is at the top and the oldest is at the bottom.